A Claude Code session that authenticates with `apiKeyHelper`, `ANTHROPIC_AUTH_TOKEN`, or `ANTHROPIC_API_KEY` may be stopped as it starts on a machine under organization policy. Sessions on a cloud provider normally escape this, but not when any of those credentials, or an API key left over from a previous Claude Console login, exists alongside the provider setup. The block comes from having either `forceLoginMethod` or `forceLoginOrgUUID` in managed settings.